**Q: My understanding is that the 70% speedup at Palo Alto Networks came from a pilot with junior developers, not from the whole engineering organization. Is that right?**

That's right. The Claude Platform case study on Palo Alto Networks ties the 70% figure to its pilot program. In that pilot, junior developers who had no prior knowledge of a complex product completed integration tasks 70% faster with Claude's assistance. The result therefore carries three conditions: the developers were junior, the product was unfamiliar to them, and the work consisted of integration tasks. The case study reports a separate number for feature development velocity with Claude on Google Cloud, an increase of 20-30%.